The siege skill of the math-proof plugin for Claude Code limits which files the orchestrating session may touch. It never writes or edits query files, answer files (finished or partial), summaries, ledger files, notes.md or proof.md. The only files it writes are state.md, index.md, the problem copy, the fallback r3_verify.md and result-so-far.md, and those last two are produced by copying or concatenation only. Beyond that, it copies or moves files only where a step says so.